The key policy on an AWS KMS key deserves a last check while you add that key to Claude for customer-managed encryption keys (CMEK). The dialog box that takes the key ARN shows a value labeled **Organization ID for the key policy**, and the policy should contain it. Make the comparison before pasting the ARN into **KMS key ARN** and clicking **Add**. This step is the same on Claude Platform and on Claude Enterprise.